A comps valuation range of $6,875M - $7,755M results when a made-up target's next-twelve-months (NTM) EBITDA of $550M is multiplied first by the 25th percentile peer EV/EBITDA multiple (12.5x, the conservative case) and then by the 75th percentile (14.1x, the optimistic case). The peer median of 13.8x gives an implied enterprise value of $7,590M. These illustrative figures show how Claude is told to apply peer multiples, with EBITDA drawn from the financial model, in Task 3 of the initiating-coverage skill in Anthropic's anthropics/financial-services repository.